# Worked Example: Ray Okonkwo's Voice Profile

The file `small-business/shared/voice-profile.md` in Anthropic's Small Business plugin ships without any real owner profile. It carries one worked example for a sample owner, Ray Okonkwo of Okonkwo Mechanical, and its closing Profiles section reads "No profile built yet. The first one gets written here."

The example fills in the file's template. That template is headed "Voice profile — <owner name>" and has a Built line (date and sources) and an Updated line (date and what changed), followed by eight fields. Part of Ray's profile reads:

```
## Voice profile — Ray Okonkwo, Okonkwo Mechanical
Built:    2026-07-27  ·  Sources: 22 sent emails, website
Updated:  2026-07-27 — initial

Greeting:      "Hi <first name>," — always first name, always comma
Sign-off:      "Thanks, Ray" — never "Best," never full name
Sentences:     Short. Average 11 words. Often fragments.
Contractions:  Yes, consistently. "I'll," "we've," "don't"
Exclamations:  Rare — 2 in 22 emails, both about finished jobs
Ask timing:    Line 2 or 3. He gets to the point fast.
Calls it:      "the work," "the job," "a service plan" — never "solutions"
Formality:     First names immediately, no titles, no corporate register
```

Three blocks close the template: characteristic phrases quoted verbatim (Ray's include "Happy to swing by" and "Straight answer:"), a "Never uses" list, and one real short email reproduced word for word as a reference point.

Ray's "Never uses" list holds "reach out," "circle back," "touch base," "leverage" and any sentence over about 25 words, among other entries. This list records the never-dos, the words and structures absent from every sample, which the file says matter most: a phrase the owner has never written instantly reveals another author. The file then sets its bar: "Anyone reading that profile can write as Ray."